**Does our default-workspace spend cap carry over to the cloud platforms?**

*Our setup checklist for Claude says "put a monthly spend limit on the default workspace." We're about to adopt Claude Platform on AWS, and another group is looking at Claude Models on Google Cloud (Anthropic managed). Same step there?*

That step has to come off the checklist for both. A workspace spend limit caps a workspace's monthly spending, but spend limits are not available for the default workspace on Claude Platform on AWS or on Claude Models on Google Cloud (Anthropic managed).

The default workspace is the one that every organization has and that cannot be renamed, archived or deleted. On these two platforms, don't plan your cost controls around a spend cap on it.